An engineering manager is deciding whether to recommend a Notion add-on to her team. She already understands that it connects their workspace to Claude Code, and her remaining question is whether it also comes with ready-made help for recurring jobs such as handling notes, findings and specs.

It does. The Notion plugin for Claude Code includes four specialized skills, and they come from the Notion Cookbook. Their names are Knowledge Capture, Meeting Intelligence, Research Documentation, and Spec to Implementation. Each targets one kind of work: organizing information, processing meeting notes, structuring research findings, and turning specifications into actionable tasks, in that order. The plugin packages these Notion Skills together with the Notion MCP server, so her team gets all four as part of the plugin itself.